**Q: New admin here. Do I need to copy our approved plugins onto each remote machine by hand before people use SSH sessions in Claude Desktop?**

You don't. For an SSH remote session, in which Claude Code runs on the remote host, Claude Desktop copies plugins from your organization's allowed marketplaces to that host. The copy includes each plugin's `hooks` directory, within the limits that apply to plugin hooks. Because of those limits, don't assume that every hook in a copied plugin comes along; review them if your team depends on a particular hook in remote sessions.